A product manager who never touches a terminal works in Cowork inside the Claude Desktop app. One afternoon her session stops with this line:

```text
Your organization has disabled API key authentication · Sign in again with your claude.ai account
```

A developer friend tells her to edit shell variables, which means nothing to her. That advice belongs to other forms of the error. The form ending in "Sign in again with your claude.ai account" appears in a session that the Claude Desktop app runs, such as the Code tab or Cowork, and the fix there is to sign in again from the app.

The first half of the message explains the cause: her Console organization's admin turned off API key authentication, so the API rejects the key being sent. The message requires Claude Code v2.1.169 or later.